**Two "not found at path" messages in the TypeScript Agent SDK**

`Claude Code native binary not found at <path>` and `Claude Code executable not found at <path>. Is options.pathToClaudeCodeExecutable set?` are two TypeScript Claude Agent SDK messages with one meaning. Either the file at the resolved path is missing, or the process cannot access it. Both possibilities need a check: confirm that the file exists at the path shown, and confirm that the running process has access to it.